**`mcp-publisher login http` with a local key**

`mcp-publisher login http` signs in to the official MCP Registry (in preview) after the `mcp-registry-auth` file is hosted at `/.well-known/mcp-registry-auth` on your domain. With a key in `key.pem`, it takes `--domain` and `--private-key`; ECDSA P-384 adds `--algorithm ecdsap384`. The extraction pipelines match those used for DNS login, and Ed25519 needs OpenSSL 3.0 or later.

```bash
# Ed25519
PRIVATE_KEY="$(openssl pkey -in key.pem -noout -text | grep -A3 "priv:" | tail -n +2 | tr -d ' :\n')"
mcp-publisher login http --domain "${MY_DOMAIN}" --private-key "${PRIVATE_KEY}"

# ECDSA P-384
PRIVATE_KEY="$(openssl ec -in key.pem -noout -text | grep -A4 "priv:" | tail -n +2 | tr -d ' :\n')"
mcp-publisher login http --algorithm ecdsap384 --domain "${MY_DOMAIN}" --private-key "${PRIVATE_KEY}"
```